For Claude to pick the best documents from a set of search results, the prompt has to carry both the question and the candidates. One layout wraps each in its own tags:

```
<question>
{query_text}
</question>
```

```
<documents>
{joined_docs}
</documents>
```

Ahead of these blocks, Claude is told "You are about to be given a set of documents, along with an id of each. Your task is to select the {k} most relevant documents to answer the user's question." The placeholders are filled with the count, the question and the joined documents. This is the re-ranking prompt template from Claude Academy's Vertex AI course.